**Why a mobile Claude subscription is managed on the device**

If payment for a Claude Pro, Max, or Ultra plan is handled on a person's iOS device, that is how subscriptions made via Claude for iOS work. The Android equivalent applies to anyone who subscribed via Claude for Android, whose device handles both the subscription and the payment. Such a subscriber cancels using the mobile steps, starting from "Billing" in the app, instead of the steps meant for claude.ai and Claude Desktop sign-ups.